Claude Opus 5.6 requires data to be retained for 30 days unless your organization qualifies for Zero Data Retention (ZDR) on it. Two arrangements are relevant. Enterprise Frontier Safeguards (EFS), the beta that uses your own bucket, can be used for this model if you're eligible for EFS. A Legacy ZDR arrangement might make EFS unnecessary, so check whether you can use Claude Opus 5.6 under Legacy ZDR.